A product manager at a software vendor is filling out a planning document and gets stuck on one question. His team's sales-analytics tool should be installed once by each client company's administrators, and he wants it listed publicly on the Zoom App Marketplace. Which kind of app should engineering create?

The Marketplace Publishing & ISV Guide in the Zoom plugin for Claude lists three app types. Account-level (Private) apps are visible only to your own organization and suit internal tools. User-managed (Public) apps are for individual users and suit user-facing apps. Admin-managed (Public) apps are installed by organization admins and suit enterprise tools.

Publishing to the Marketplace means creating a Public app, so Account-level (Private) is ruled out. Of the two Public types, Admin-managed matches his plan, since company admins do the installing and the product is an enterprise tool.